**Q: I'm the on-call engineer for next week's cutover from `claude-fable-5` to `claude-fable-5-2`. Anything on the capacity side that could bite us?**

Two things deserve a look before production traffic moves.

The first is rate limits. Claude Fable 5.1 and Claude Fable 5 share a single rate limit, while Claude Fable 5.2 has a separate one of its own. The headroom you see on Claude Fable 5 doesn't describe the new model, so check the Claude Fable 5.2 limit directly.

The second is Priority Tier. Claude Fable 5 is supported on it and Claude Fable 5.2 isn't. If your organization holds a Priority Tier commitment, plan capacity for the Claude Fable 5.2 traffic separately rather than counting on that commitment.